**Q:** Weird one: script B in my Claude Managed Agents session started in a directory that only script A had changed into. Is state leaking?

**A:** That can happen in a cloud environment with async tools (beta, header `managed-agents-2026-04-01`). A thread's scripts share one shell, so the working directory and environment variables can carry over from one call to the next, even across scripts.

Don't build on the carryover, because the shell can restart at any time. A command that sets what it needs in the same `bash` call doesn't depend on earlier state:

```bash
cd /workspace/app && export MODE=test && make check
```